`<budget:token_budget>` is a tag the Claude API writes into the system prompt of every request to a context-aware model:

```xml
<budget:token_budget>200000</budget:token_budget>
```

Its value is the total context window. Only Claude Sonnet 4.5 and Claude Haiku 4.5 have context awareness, the ability to track remaining context, and no other model receives the tag. You never send it yourself. Claude Sonnet 4.5 is retired on Anthropic-operated platforms, while partner-operated platforms set their own retirement schedules.